Getting a truly random pick from 1 to 10 requires a program that gets written and run, since a predicted answer is only the likeliest one. A user of claude.ai can have Claude do this by typing "Make a small random number generator and use it to pick a random number between 1 and 10." Claude then reports the number that its short program returned. The exercise appears in AI Fluency for Scientists (beta) on Claude Academy.